**Controlling who creates with Claude Design**

Suppose an Enterprise organization wants its product team to make designs with Claude Design, in conversations and the Artifacts tab, while reviewers only open, comment on, and use what the team shares. Custom roles support this arrangement. The product team's role needs the Design capability, found under Artifacts, and the reviewers' roles leave it off. Because a member gets a feature if any of their custom roles grants it, reviewers must have Design off in every role that they hold.